**Japan's Consumption Tax Act and Anthropic**

Japan's Consumption Tax Act requires digital service providers from overseas to tax their Japanese customers. This law is the reason Anthropic adds Japanese consumption tax (JCT) to its services for Japanese customers, at a rate of 10% effective April 1, 2026. Anthropic has complied with the legal obligation and has completed registration as a qualified invoice issuing business.